# Questions from an LLM gateway rollout of Claude for M365 telemetry

**Why do our spans show no user?**
An LLM gateway is a direct-provider deployment, as are Bedrock, Vertex AI, and Foundry. Its OpenTelemetry audit trail contains prompts, tool inputs and outputs, and document URLs. It has no Claude user identity unless members sign in through the Enterprise Admin Console.

**How can we attribute them?**
One option is a per-user attribute in `otlp_resource_attributes`. That configuration key adds attributes you choose to the resource of each span and log record bound for your collector. It can record a team or user, or feed a backend that routes or filters on resource attributes. A bootstrap endpoint, which returns configuration to the add-in as JSON, can label one user like this:

```json
{
  "otlp_endpoint": "https://otel-collector.example.com",
  "otlp_resource_attributes": "enduser.id=alice@example.com,team.name=platform"
}
```

Keep the value a JSON string, never an object or array.

**Do the labels appear on the metrics sent to Anthropic?**
No. The add-in leaves them off those metrics.

**Should we percent-encode the values?**
Only in a manifest URL, where a space, `&`, `#`, `+`, or `%` in a value needs encoding. Bootstrap responses and ID token claims are used as written, without percent-decoding, so `data%20platform` would stay exactly that.

**Our configured MCP servers are connected. Why does `agent.query` count 0?**
The add-in records MCP connection counts, and the three `mcp.fetch_*` attributes, when it finishes loading the connectors of a user's Claude account. At that point it counts every connected or failed server, including ones from the deployment's configuration. On a third-party platform connection, including one managed from the Enterprise Admin Console, those connectors are never loaded, so the counts stay at 0.